The job-post-builder skill, part of Anthropic's Small Business plugin in the GitHub repository anthropics/knowledge-work-plugins, can route an offer letter to DocuSign. This happens in Phase 6 of the skill's workflow, and only when the user chose DocuSign back in Phase 1. The skill does the routing with Claude in Chrome, which drives the DocuSign user interface in the browser, so the business owner does not have to operate DocuSign manually.